Anthropic's article introducing its Enterprise AI Transformation Guide for Retail opens with the claim that most enterprise AI initiatives "start strong and stall fast." Anthropic said it had spent the past year working with retail organizations at different stages of that journey. Some of those organizations were stuck in what the article calls "pilot purgatory", while others were scaling AI across thousands of employees.